When a roof-shading simulation finishes, a solar installer's quoting assistant builds one message for Claude: the homeowner's latest roof photo on top, the simulation output underneath. The request comes back with `` `tool_result` blocks must come before other content ``.

The simulation runs as an async tool on the Claude Messages API. Its call was answered earlier with `status: "running"`, so the output is a late result, meaning a `tool_result` that follows an earlier result of the same call. Because the photo and the late result share one `user` message, the fix is a reorder inside that message, and nothing needs to be deleted:

```text
Rejected               Accepted
user:                  user:
  image                  tool_result (late)
  tool_result (late)     image
```

Move all of the message's `tool_result` blocks ahead of the text or image. Check the preceding message as well: consecutive `user` messages are merged, so content there counts too.